**I expected to see the agent's outgoing question to its advisor as `agent.thread_message_sent` on the Managed Agents session stream. Am I dropping events?**

You aren't missing anything. In Claude Managed Agents (beta), the platform composes the input for a consultation with the advisor model, so the agent doesn't send it. No `agent.thread_message_sent` event appears on the session's event stream for a consultation, and no `agent.tool_use` events are emitted either. What the session stream does show is the advice arriving as `agent.thread_message_received`, plus the lifecycle events of the `anthropic.advisor` thread. One place does contain a sent event: list the advisor thread's own events, and the advice appears there as `agent.thread_message_sent`. Advisors are not offered on Amazon Bedrock.